At the end of each term, a school district's script takes substitute teachers off their Claude Enterprise teams. Some removals return 404, others return 400, and the developer's handler labels both as "unknown failure."

The two codes have distinct documented causes on the Admin API endpoint `DELETE /v1/organizations/rbac_groups/{rbac_group_id}/members/{user_id}`, which removes a member from a group. It returns 404 if the user is not a member of the group. It returns 400 for `scim` groups, meaning groups provisioned by the identity provider, because their membership is managed in that provider.

The handler can split accordingly. For a 404, it checks the group's member list, since the teacher may have nothing to be removed from. For a 400 on a group with `source_type: "scim"`, the change has to be made in the identity provider, and repeating the API request won't help.